**Which plugin components can be toggled without losing the cache**

Content appended to the end of a conversation leaves the earlier part of a request unchanged, and prompt caching can still serve that earlier part. Claude Code uses this approach for six kinds of plugin component: skills, commands, agents, hooks, monitors and themes. Turning on a plugin made only of these costs the processing of the new content and nothing more. To predict the price of toggling a plugin mid-session, look at its component types, because this guarantee covers those six and a plugin may ship others.